**Q: If my Anthropic federation rule is enabled for three workspaces, the token it gives me works across all three, right?**

No. A federation rule, which binds an external OIDC identity to Anthropic, evaluates its match conditions and then mints an OAuth access token for the resolved target. That token is scoped to a single workspace, and it has to be one where the rule is enabled. When the rule is enabled for more than one workspace, as yours is, the caller chooses which one at exchange time. Enabling the rule in three workspaces therefore gives the caller three options, while each minted token still covers only one. The `anthropic_federation_rule` data source in the Anthropic Terraform provider lists the enabled workspaces in `workspace_ids`.